**Working backward from files that are ready for the agent**

The end state is simple: the session's files sit in the working directory of a self-hosted sandbox before any tool has run. In Claude Managed Agents (beta), reaching it depends on two earlier steps, as Anthropic mounts no files there. The launch code, meaning a spawn script or `--on-work` handler, can only copy files once it has retrieved the session and read its `metadata`. That read is useful only if file references were written to `metadata` beforehand. Run forward, the order is to write references, retrieve and read them, then copy. This procedure is called staging files.